**One bad value, two symptoms: `inferenceProvider` in Claude Desktop on 3P**

The configuration for Claude Desktop on third-party (3P) includes the key `inferenceProvider`, which identifies the chosen provider. A mistake in this key can lead either to the standard claude.ai sign-in screen or to a configuration error. For an unrecognized value, the outcome depends on where that value is stored.

| Mistake | What the app shows |
|---|---|
| `inferenceProvider` is missing | claude.ai sign-in screen |
| The key's name is misspelled | claude.ai sign-in screen |
| Unrecognized value in the local configuration file | claude.ai sign-in screen |
| Unrecognized value in Windows policy under `HKCU` | claude.ai sign-in screen |
| Unrecognized value in a macOS configuration profile | Configuration error |
| Unrecognized value in Windows policy under `HKLM` | Configuration error |
| Unrecognized value in the root-owned policy file on Linux | Configuration error |

Windows shows the contrast most clearly. An identical typo in the value sends users to the sign-in screen when it is under `HKCU` and raises a configuration error when it is under `HKLM`.

A configuration error doesn't always involve `inferenceProvider` itself. The app also shows one when a key that the chosen provider requires is missing or invalid, so a correct provider value doesn't rule the error out.

To investigate a configuration error, open **Help → Troubleshooting** in the app or read the application log, `main.log`. Windows keeps it at `%LOCALAPPDATA%\Claude-3p\Logs\main.log`. On a Mac, the path is `~/Library/Logs/Claude-3p/main.log`, and on Linux it is `~/.config/Claude-3p/logs/main.log`.